**Q: So Composer is basically Claude out of the box with Vapi's logo on it?**

That undersells Vapi's part. Composer is the AI agent that lets Vapi users build and configure voice agents through conversation, and Claude provides its intelligence layer. Everything else was built by Vapi's team, including the architecture and the observability. Vapi's engineers also wrote the fallback logic between two routes to Claude: the direct Anthropic API and Amazon Bedrock. The architecture they built is modular, with a runtime router, a shared chat kernel and a pluggable UI shell, and it replaced a first version that relied on one giant system prompt.